Marcus reads the shift summary on his phone during a train commute, and past handoffs have run so long that he gave up halfway. The report template in the `oncall-handoff` skill of Anthropic's claude-tag-oncall plugin sets a limit aimed at this. It has five sections: TL;DR, Open items, Incidents, Alerts and pages, and Notes for next oncall. A quiet window gets fewer, because empty sections are deleted. The length test is stated directly: "If the report does not fit on two phone screens, something in it is not carrying its weight." After a calm week with no incidents, for example, Marcus would see no Incidents heading at all, and a busy week's report still has to fit on two screens of his phone.